**Why did the reply end there?**

Game developer Ilya notices that some Claude Code answers stop earlier than he expects. He can't tell from the transcript whether the reply finished, hit a length limit, or was declined.

Claude Code tracing (beta) records the reason on the `claude_code.llm_request` span, which covers an API request. The `stop_reason` attribute holds the API response's stop reason, such as `end_turn`, `tool_use`, `max_tokens`, `stop_sequence`, `pause_turn`, or `refusal`. The same value appears in `gen_ai.response.finish_reasons`, an OpenTelemetry GenAI semantic convention attribute, wrapped in a string array. A query on that attribute has to treat it as an array.

For refused requests, Claude Code v2.1.341 or later adds `refusal_category`, the category of the refusal, when one is available. Ilya counts spans by `stop_reason` and checks `refusal_category` on the refused ones.